A logistics company runs a shipment-tracking bot on the Claude API, with regional teams each sending traffic through their own workspace. Every team uses a byte-identical prompt, yet fewer requests than expected reuse earlier processing, and an engineer is about to rewrite the prompt.

The split in traffic deserves a check first. Prompt caching, which stores a processed prompt prefix for reuse, keeps entries isolated by scope:

- On the Claude API, Claude Platform on AWS and Microsoft Foundry, caches are isolated per workspace.
- On Amazon Bedrock and Google Cloud, caches are isolated per organization.
- Caches are never shared across organizations.

Because the regional teams use separate workspaces, each one writes and reads its own entry for the same prompt. That alone can explain a low hit rate with nothing wrong in the prompt. Sending the shared traffic through one workspace lets those requests use the same entry.